Taking part in the Anthropic DevRel team's Claude Code playground on GitHub comes with an expectation about behavior, and it covers every participant in the project. The contributing guidelines of anthropics/claude-code-playground state it alongside the Contributor License Agreement check on pull requests. The document that participants are expected to follow is the project's Code of Conduct, found in the file `CODE_OF_CONDUCT.md`.